**`diagnostics.previous_message_id` in the Claude API**

`diagnostics.previous_message_id` is what a developer passes on a Messages request to use cache diagnostics, the Claude API feature that explains why a request missed the prompt cache. Anthropic announced the feature on May 13, 2026, as a public beta, so passing it is not enough alone: the request must also send the beta's header. The two names are:

```text
Pass on the Messages request:  diagnostics.previous_message_id
Header to send:                cache-diagnosis-2026-04-07
```